Why does the same request produce a moving reasoning gauge on one model and a dead one on another? A bird identification app runs Claude Opus 5.6 for subscribers and Claude Opus 4.8 for everyone else. Both stream with `display: "summarized"` and send the `thinking-token-count-2026-05-13` beta header, but only subscribers see the gauge move.

The header adds `estimated_tokens`, a beta estimate of reasoning tokens, to `thinking_delta` events in the Claude API stream. Its availability depends on the model and the `display` value:

| Model | Estimates arrive with |
| --- | --- |
| Claude Opus 5.6, Claude Sonnet 5.6 | Any `display` value, including `"summarized"` |
| Other models | Any value except `"summarized"` |

On Claude Opus 4.8, the app has to choose between them. It can keep summaries and hide the gauge, or use another value such as `"omitted"` and receive estimates.